Yusuf runs a two-person consultancy with one Claude Code plugin that he plans to share openly and another that stays proprietary. He wants a short list of the usual legal terms and the exact text to enter for each.

The `license` field in `plugin.json`, the plugin's manifest, takes a license identifier string. The plugin-dev manifest reference lists six common values. `"MIT"` is permissive and a popular choice. `"Apache-2.0"` is permissive with a patent grant. `"GPL-3.0"` is copyleft. `"BSD-3-Clause"` is permissive, and `"ISC"` is permissive and similar to MIT. `"UNLICENSED"` means proprietary, not open source.

Yusuf sets `"MIT"` for the shared plugin. For the proprietary one he writes:

```json
{
  "license": "UNLICENSED"
}
```